**Q: Exact Strict Mode wording for the prior-auth skill's rubric?**

The Prior Authorization Review Skill in Anthropic's anthropics/healthcare repository gives this text in `references/rubric.md`, for updating Step 3 of "How to Apply These Rules":

```
If provider not verified → DENY
If any codes invalid → DENY
If required criteria NOT_MET → DENY (only use PENDING for INSUFFICIENT)
```

Strict Mode is the optional configuration for organizations that want to deny certain requests automatically instead of pending them. Required criteria rated INSUFFICIENT still lead to PENDING. The default policy, Lenient Mode, recommends PENDING for all three of these conditions, and enabling Strict Mode also involves changing the matching rows of the rubric's decision table to DENY.